To open its first sales conversation with evidence, the AWS consultancy Caylent prepares three things ahead of any signed contract: a breakdown of complexity, an estimate of time, and a projection of savings. Pre-sales analysis of this kind once took weeks and now takes hours, because Caylent runs it through Caylent Accelerate, its agentic delivery system built on Claude.